Some requests tied to a user profile that Anthropic hasn't approved may succeed in a workspace where Enterprise Frontier Safeguards (EFS) is on. They remain covered by EFS, with their safety data kept in that workspace's bucket. A platform that scans its errors to list unapproved profiles could therefore miss some, which is why approval errors such as `storage_not_approved` shouldn't serve as that test.